**DECISION REQUIRED: APPROVE OR REJECT**

This heading marks a bold block that the `data-consolidate` skill in Anthropic's Claude for Manufacturing plugin places at the top of the reply and the report, without replacing either, for each key normalization still awaiting a yes. The block gives the exact pair (for example `4471B` to `PN-4471-B`), why it is proposed and its limits, the rows and quantities it touches, what approving and what rejecting each do, and the reply asked for. Questions with no automatic fix, such as orphans, duplicates and missing units, are never folded in, and approving the block resolves none of them.